A purchasing officer is writing a vendor comparison in Google Docs. The facts she needs are scattered: one quote came as a PDF, last year's orders are in a CSV export, a third supplier sent a Word file, and more background lives in other tools her company uses. Retyping it all would take the day.

Claude for Google Workspace, a beta add-on for Docs, Sheets and Slides, offers two ways to bring outside material in. The first is reference files. She can drop a PDF, CSV or Office file into the sidebar, and Claude reads it alongside the file she has open. That covers the quote, the export and the Word file. The second is connectors, which pull context from her other tools into the sidebar. Claude can read the connectors that her organization has enabled.